**My agent keeps scraping platform.claude.com by hand. Is there something purpose-built?**

*Senior backend dev here. Our assistant pulls raw pages whenever it needs Claude API details, and it feels clumsy.*

There is: the Claude Platform docs MCP server. It is the recommended route for an agent session to read the current Claude Platform documentation. The server exposes four tools: `search_docs`, `get_doc`, `get_navigation` and `get_api_endpoint`. When `search_docs` and `get_doc` are available in the session, have the agent use them.

Keep your fetching code as a backup. If the server's tools aren't available, or a call to one of them fails, the agent can use a web fetch tool or `curl` on a docs URL ending in `.md`, which returns Markdown.